**Q: Before I run the mcp-builder evaluation script, do I need to have my MCP server already running, or does it start the server for me?**

That depends on the transport, meaning the way the script connects to the server. In Anthropic's mcp-builder skill, `scripts/evaluation.py` supports three, selected with `-t`: stdio, sse (Server-Sent Events) and http (Streamable HTTP).

With stdio, the script launches the MCP server process and manages it for you, so you should not run the server manually. With sse or http it is the reverse: you must start the server separately before running the evaluation, and the script connects to that already-running server at the URL you specify.